Setting up the beta SDK client for Claude Platform on AWS takes two additions in both Rust and Java. A Rust project runs `cargo add anthropic --features aws` and `cargo add tokio --features macros,rt-multi-thread`. A Java project, built with Maven or Gradle, declares two artifacts from the group `com.anthropic` at version 3.27.0: `anthropic-java` and `anthropic-java-aws`. In Maven they look like this:

```xml
<dependency>
    <groupId>com.anthropic</groupId>
    <artifactId>anthropic-java</artifactId>
    <version>3.27.0</version>
</dependency>
<dependency>
    <groupId>com.anthropic</groupId>
    <artifactId>anthropic-java-aws</artifactId>
    <version>3.27.0</version>
</dependency>
```